In `user.tool_confirmation`, the Claude Managed Agents event that approves or denies a paused tool call, `tool_use_id` expects an event ID despite its name. Fill it with the `sevt_...` ID of the event that triggered the pause, which is an `agent.tool_use`, `agent.mcp_tool_use` or `agent.custom_tool_use` event. An ID that begins with `toolu_` does not belong in this field.

```json
{ "type": "user.tool_confirmation", "tool_use_id": "sevt_abc123", "result": "allow" }
```